**Two engineers plan a profile swap**

Priya and Tom maintain a product on Claude Platform. An end customer has asked for their data to be erased and wants to keep using the product. The customer's user profile, the `uprof_` record sent with their requests, is attached to a workspace.

**Tom:** Can we delete the profile now and create another afterward?

**Priya:** The order is reversed for someone who stays. We create the new profile, switch their requests to the new ID, and delete the old one last. If they were leaving, we'd stop sending the ID and then delete. If we offered them zero data retention (ZDR), we'd check the rules on replacing a user profile before any of this.

**Tom:** Then we point the existing workspace at the new profile.

**Priya:** A workspace's attached user profile can't be changed. They need a new workspace, and files and other data don't move between workspaces. We set it up and move their requests there before archiving the old one, because archiving stops all requests through it and can't be undone.

**Tom:** Does deleting the profile wipe the old files?

**Priya:** It removes what we supplied for the profile, such as `name`, `external_user_details`, and `metadata`. Workspaces, files and message batch results survive it, and Anthropic keeps its trust and safety records about that ID.

**Tom:** So archiving wipes them.

**Priya:** It doesn't, and afterward we can't download or delete them. We take out what's still needed and delete what must be erased while the old workspace is active. Archiving follows, and the old profile's delete comes after that.